Kenji manages a small logistics team in Nagoya and is comfortable reading English but struggles to follow it spoken at speed. When a colleague described attending Anthropic's Tokyo event, he asked whether someone like him could have kept up with the talks.

At Code w/ Claude 2026 Tokyo, sessions ran primarily in English, with some in Japanese that were marked as such on the agenda, such as "The last mile is the spec" by Hitoshi Tsuyuki and Sumiki Hori of Tsukumo Labs Inc. Live simultaneous interpretation was available in both directions throughout the event, so English talks could be heard in Japanese and Japanese talks in English. Office hours, which attendees signed up for in advance, were held in English.